**Why a Claude tier can look more expensive than it is**

A strong Claude tier may appear unaffordable simply because its prices were multiplied by token counts collected at a different effort than the low setting being estimated. The overstatement comes to about the ratio between those effort levels. If the inflated number removes the tier from a model × effort cost search, no failed run signals the mistake, and the potential winner goes untested. The safeguard is the effort-matching requirement, applied at the cost-plausibility screen before any tier is ruled out.